**`served_version_id`: write it on each CI run, from your own records**

`served_version_id` names the plugin version members are served in the Claude Enterprise Plugins API. A CI pipeline should set it as the last step of each run through `POST /v1/organizations/plugins/{plugin_id}`, including runs that promote no build and runs where the desired version is already being served. The value should come from a record the pipeline keeps of every version ID it has set. Reading the field back from the plugin is the wrong source, since it might name a version that was saved in claude.ai.